**Putting numbers on AI fluency**

Quantifying skill at working with AI requires a list of concrete behaviors. For its February 2026 AI Fluency Index, Anthropic started from 24 of them, each taken as an example of humans and AI collaborating safely and effectively. Anthropic defined that set of 24 with the help of a framework that it created together with two professors, Rick Dakan and Joseph Feller. Its name is the 4D AI Fluency Framework.